`payload_signing_enabled = true` in a profile in `~/.aws/config` is the line to remove when an S3 upload through a Claude Tag federated AWS connection fails with `chunked signing (<mode>) is not supported through the proxy`. As an alternative, have Claude add this line to the same profile:

```
request_checksum_calculation = WHEN_REQUIRED
```

Either change makes the client send the upload in a form that Agent Proxy signs. Retry afterward, and contact Anthropic if the upload still fails.